# Worked Example: Sharing a Signups Dashboard Made in Claude Data

Priya works at a company on a Team plan and has access to its Snowflake warehouse. In a chat she asks Claude, "Show weekly signups for the last six months, split by plan," and Claude Data builds a dashboard. Three questions follow.

**Can the marketing team see the numbers without Snowflake access?** Yes, with live sharing, a beta feature that is on by default for Team plans. It shows people in Priya's organization the results that come from her connections, saved results included. Since it runs on her access, everyone she shares the dashboard with sees those numbers, even though the marketers cannot reach the warehouse themselves. She reviews each chart before going ahead.

**How far does that extend?** Live sharing covers only the exact queries the dashboard needs, which here are the queries behind the signup charts. Changing one of them requires an editor's approval.

**Can an outside agency receive her work?** Items made in Claude Data can be shared beyond the creator's organization as well as within it. Priya keeps the two capabilities distinct: sharing can reach people outside the company, whereas live sharing is the feature for showing results from her connections to people in her organization.

Priya then asks Claude to "Add a filter for region" and requests a data story from the same numbers. Her Claude Data activity counts toward her plan's usage limits, just as the rest of her work with Claude does, so she includes it when she considers how much she has used.